# The handbook-updates skill: why a small edit needs a review

An employee handbook is a set of linked documents, and an edit in one place can leave another place wrong. The handbook-updates skill is built around that problem. It belongs to Anthropic's employment-legal plugin, also called the Employment Counsel plugin, in the anthropics/claude-for-legal repository on GitHub. The skill compares a proposed change with the handbook's current text, then flags the ripple effects and the impact on state supplements, the state-specific additions that modify handbook sections.

The skill's own illustration is the PTO policy. Changing it also touches the final pay calculation, the cross-reference in the leave policy and three state supplements. The goal is to locate such ripples before they turn into inconsistencies.

The skill is meant for moments when a user says "update the handbook", "add this to the handbook" or "handbook change", or has a policy ready for insertion. Its workflow has five steps:

1. Get the change.
2. Diff it against the current handbook.
3. Find cross-references.
4. Assess the impact on state supplements.
5. Run a promise check, which asks whether the change reduces something the old version promised.

Three jobs fall outside the skill's scope. It does not approve handbook changes, because that decision belongs to HR or legal leadership. It does not communicate changes to employees. It also does not track acknowledgments. As with every output of the employment-legal plugin, the result is a draft for attorney review and not a legal conclusion.